**What the firewall team needs to open**

At an engineering consultancy, outbound traffic is blocked unless a host is listed. Marta, the network administrator, has been asked to clear the way for staff logging in to Claude from PowerPoint and Outlook.

Claude for Microsoft 365, when managed from the Enterprise Admin Console, needs the network to allow the add-in's third-party platform domains plus these:

```text
claude.ai
assets-proxy.anthropic.com
api.anthropic.com
hcaptcha.com
*.hcaptcha.com
challenges.cloudflare.com
```

An organization that uses single sign-on must also allow these two:

```text
api.workos.com
sso.claude.com
```

Marta has one more list to review if the organization uses IP allowlisting for Claude. That allowlist must include the public IP addresses that members connect from.